When one of a case's runs ends on an API error during a two-arm plugin eval in Claude Code, the baseline comparison for that case shows a dash instead of numbers. A two-arm run of `claude plugin eval` tests the case both with the plugin loaded and with no plugin. The affected case prints `—` under `W/OUT` and `Δ`, and stderr carries the warning "ended on an API error and scored 0 without grading".